**An attachment id that no running hook carries**

When a mod passes an attachment `id` and no `prompt.submit` hook in flight lists that `id` in its `e.attachments`, Claude Code reports `no prompt.submit in flight carries an attachment under that id`. Two things must line up: the call happens within a `prompt.submit` hook, and the `id` appears in that same hook's `e.attachments`. The call subject to this rule is `$.prompt.media`, so move it into the hook that lists the attachment. The types for your Claude Code build are the place to check its definition.